Of three workspaces at a wedding-invitation design studio, the new one for its copywriting helper is meant to use the studio's own Azure key. The key is already registered and verified, and the developer asks which clicks tie it to that workspace.

On Claude Platform, a customer-managed encryption key (CMEK) is attached on the Data retention page of the Claude Console. Select the workspace in the dropdown menu at the top. Under **Encryption key**, pick the key and click **Save**. Tick the checkbox stating that you have read the CMEK documentation, then click **Confirm**. **Workspace settings updated.** appears when the change is made. Check the workspace name before confirming, because the attachment is permanent. The key can't be removed from the workspace or replaced, and Anthropic can't recover protected data if the key is deleted.